An interactive-fiction platform lets writers choose a model from a dropdown, and a "quick reply" toggle tells the model to skip its reasoning step. The toggle works with Opus 4.8, yet every toggled request to Fable 5.1 on the Claude API returns HTTP 400. The developer lowered the effort level, and the error stayed.

The toggle adds `thinking: {type: "disabled"}` to the request. Opus 4.8 and Opus 4.7 accept that value. Fable 5, 5.1 and 5.2 and Mythos 5, 5.1 and 5.2 reject it with a 400 at any effort level, which explains why changing effort had no effect.

The fix is to leave the `thinking` parameter out entirely for the Fable and Mythos models. In the app, the toggle should add the field only for models that accept it and send no `thinking` key when a Fable or Mythos model is selected.